A mobile-app agency wants an agent to check out a client's GitHub project and run its test suite, with a service key supplied through an environment variable. On the agency's just-installed self-hosted Claude Managed Agents server, neither the session nor the credential can be created.

Each step relies on a feature that is off after installation. Until Git repositories are set up on the server, a session with a `github_repository` resource can't be created. Until environment variable credentials are set up, an `environment_variable` credential can't be created. These are separate server settings, and the agency's workflow needs both. The right order is to configure them on the server first and create the application's agents afterward.